**Counting tool changes behind a Claude Code cache miss**

If Claude Code attributes the latest prompt cache miss to a change in the request's tools, a status line script can also show how large that change was. The miss diagnosis then includes two numbers: one for tools that joined the request and one for tools that were dropped from it. They come with the cause name `tools_changed`, so read them with a fallback in case the cause is a different one. The numbers are `tools_added` and `tools_removed`, found in `prompt_cache.last_miss_cause`, which needs Claude Code v2.1.260 or newer.